**Creating the nda-first-review skill in Claude**

`nda-first-review` is an example of a skill, a saved workflow, made from an NDA review you completed with Claude. You create it by sending a message like this one in the same chat as the review:

```
Save the way you did this review as a skill named nda-first-review, so any reviewer on my team can run it on a new NDA. Keep every step and its order. The skill must never send, sign, or forward anything.
```

Save the skill when Claude finishes. If skills are off for you, keep your first review message and reuse it.